**Q: If I install a Claude Code plugin from the shell while I'm inside a repo, it goes to that project automatically, right?**

No, the default is `user` scope. `claude plugin install <plugin> [options]` installs a plugin from one of your marketplaces, and the scope, which names the settings file the command writes to, comes from the `-s` or `--scope` flag. That flag takes `user`, `project`, or `local`, and leaving it out means `user`.

To install for the project, say so explicitly. The subcommand also has a short alias, `i`:

```bash
# user scope (the default)
claude plugin install formatter@my-marketplace

# project scope, using the short forms
claude plugin i formatter@my-marketplace -s project
```